**How version numbers work in the Anthropic Python SDK**

Two version numbers matter when Python code calls the Claude API through the `anthropic` package. One is the version of the package itself, such as 2.0.0. The other is the API version, a dated identifier such as `2026-10-21`. Every request to the Claude API uses an API version.

The package's numbering generally follows Semantic Versioning (SemVer), the convention in which a version reads major.minor.patch and incompatible changes are reserved for major releases. The word "generally" is important here. Certain backward-incompatible changes may arrive in a minor release of the Anthropic Python SDK, so a minor upgrade does not come with a guarantee of full backward compatibility.

The API version is tied to the first of the three numbers. Requests sent through the Python SDK use whichever API version was current at the time the SDK's major version was released. It follows that the route to a new API version is an upgrade to a new major version of the package. A minor or patch release within the same major line leaves requests on the API version that the line started with.

Release 2.0.0 shows the rule in action. It is the first version of the Python SDK to use API version `2026-10-21`. An application on an earlier major version does not send its requests with `2026-10-21`, and it starts doing so once it moves up to 2.0.0.